**Q: I'm new to Zoom's reporting APIs and want our meeting numbers in a BI dashboard. Does the Zoom plugin for Claude show how to get the data out?**

Yes. The Zoom plugin lives at `partner-built/zoom-plugin` in Anthropic's `anthropics/knowledge-work-plugins` GitHub repository, and its usage-reporting-analytics use case shows three patterns in JavaScript for moving Zoom report data into business intelligence (BI) tools. The first is a CSV export, which gathers the meetings in a date range and writes them to a file. The second is a JSON export to a data warehouse, with records prepared for BigQuery or Snowflake. The third is a scheduled job that runs the warehouse export once a day. The guide lists an admin or owner account and the `report:read` scope as prerequisites.